**A full server log fetched, ten error lines counted**

Say a tool returns an entire log to Claude's script, and the script prints only the last 10 errors. The log itself adds nothing to input/output token usage. What counts is the final code execution result holding those lines, plus Claude's response. That accounting applies to programmatic tool calling on the Claude API (code execution `code_execution_20260120` or later), and the feature is priced the same way as code execution.